**Which model a member of several groups starts on**

Suppose a member of a Claude Enterprise organization is in two groups. One group's custom role starts new conversations on Claude Sonnet 4.6, and the other's starts them on Claude Opus 4.7. The member gets Claude Opus 4.7, because model family decides first and the more capable family wins. Had both roles chosen models from one family, the later release date would win. This is the rule for multiple custom role default models: the most capable one applies. It affects only members whose role is set to "Custom."